`CRAWL.md`, in the fraud-detection skill of Anthropic's healthcare plugin, covers the case where a state's Medicaid index page is a hub, meaning it links out to per-specialty sub-pages. Claude is told to follow 2–3 of the sub-pages most relevant to the skill's fraud detectors (Transportation/NEMT, Personal Care/HCBS, Physician, Pharmacy, DME) and capture the PDF links there. The file says not to crawl exhaustively and sets a target of about 10–20 docs per state.